Two million batched output tokens come to $25 at $12.50 per million and $75 at $37.50 per million; the matching input rates are $2.50 and $7.50. On Claude's Message Batches API, the lower pair covers five models: Claude Opus 5, Opus 4.8, Opus 4.7, Opus 4.6 and Opus 4.5. The threefold higher pair belongs to Claude Opus 4, which is retired apart from Claude Models on Google Cloud (Google managed), and Claude Opus 4.1, which is retired apart from that same platform and Bedrock.